**One request, one credential: a Claude API rule and its effect on PHP and Ruby code**

The Claude API expects a single credential for each request. The SDK releases for API version `2026-10-21` enforce a matching rule when a client is constructed.

In the PHP SDK v1, `Anthropic\Client` draws its credential from `apiKey`, `authToken`, or `credentials`. Supplying two is an error:

```php
// Throws \InvalidArgumentException
$client = new Client(apiKey: $key, authToken: $token);
```

Earlier PHP versions sent the key as `X-Api-Key` and the token as `Authorization`. Even `new Client(authToken: $token)` used to pick up the key from `ANTHROPIC_API_KEY` and send it as well; v1 sends just the token. An empty string is treated as a passed value, so `new Client(apiKey: '')` sends no credential, and only `null` leaves an argument unpassed.

Ruby's `Anthropic::Client.new` raises `ArgumentError` when it receives more than one of `api_key:`, `auth_token:`, `credentials:`, and `config:`. For a key plus a token, the message is "Pass at most one of `api_key:`, `auth_token:`, `credentials:`, or `config:`. Received `api_key:`, `auth_token:`." Older releases sent the key and ignored the token, raising only for `credentials:` with `config:`. The repair is `Anthropic::Client.new(api_key: api_key)`. A `nil` argument doesn't count, and Ruby's platform clients follow their own rules.

Some deployments do carry two secrets: a token for a gateway and a key for the API behind it. PHP v1 supports that layout if the token goes in `authToken` and a middleware adds the `X-Api-Key` header, making no `withoutHeader` call. The gateway then has one job before forwarding: remove its `Authorization` header, so that the Claude API receives the key alone.